`"Missing input: package"` is the content that Anthropic's Python async tool loop example returns when Claude calls the slow `run_tests` tool without a usable `package`. The check in `start_tests` catches a value that is absent or is not a string. The function returns before it submits any work, so the call never becomes a running call, and the Claude Messages API receives a failed `tool_result`.

```python
package = tool_input.get("package")
if not isinstance(package, str):
    return {
        "type": "tool_result",
        "tool_use_id": tool_use_id,
        "content": "Missing input: package",
        "status": "failed",
    }
```